Amazon Bedrock's async tools list for the Messages API contains 10 models: Claude Fable 5.1 and 5; Claude Mythos 5.1 and 5; Claude Opus 5.5, 5 and 4.8; Claude Sonnet 5.5 and 5; and Claude Haiku 5.5. With async tools, an application answers a slow tool call at once with a `tool_result` block marked `status: "running"` and supplies the outcome later. Amazon Bedrock (bedrock-runtime) is a separate entry with a list of its own.